**Could I route just the summarizing step to a different Claude model than the one handling the chat?**

Only to a model with preserved thinking, if you want earlier thinking to stay usable. Preserved thinking means the model checks earlier thinking blocks against the conversation that produced them. For thinking in kept turns (those following the compaction block) to stay valid, the compaction request must run on such a model. The rule reaches back to every compaction request made since a thinking block was produced, so a correct latest compaction doesn't make up for an earlier one that missed it. A simple way to comply is to send every compaction request to the conversation's own model, for example `claude-sonnet-5-6` throughout. This applies to the Claude API's compaction beta, header `compact-2026-09-04`.